# Application Review: A Five-Person Testing Firm's Red Team Access Draft

These are review notes on a small penetration testing firm's draft application to Anthropic's Cyber Verification Program (CVP). The firm wants Red Team Access, the tier for authorized offensive testing with Claude, available to organizations on Enterprise and API plans.

**Draft: "Our founder received a CVE credit at a previous employer."**
This doesn't fit the main category for testing firms, where the proof must be in the firm's own name. Any single one of these would qualify: a recent CVE credit, a CVE Numbering Authority listing, full membership in the Forum of Incident Response and Security Teams (FIRST), or a testing accreditation such as CREST, CHECK, or FedRAMP 3PAO. The firm has none, so it should use the smaller-firm category.

**Draft: "We registered three years ago, our site describes our services, and two testers hold offensive security certifications."**
Three of the four smaller-firm items are met: registration at least one year old, public information about testing services, and at least two certified testers. All four are required. Add a redacted statement of work, test report, or client reference from the last 12 months.

**Draft: "We use MFA and rotate API keys monthly."**
Both points fall short. Red Team Access requires phishing-resistant multi-factor authentication (MFA) and API keys replaced at least every seven days. The firm must also attest to company-domain accounts, organization-controlled devices, outbound network controls, and background checks.

**Draft: "We will begin client tests once approved."**
Work for customers is external use, which CVP doesn't allow by default. It needs a separate approval after the firm is approved for internal use. The word "once" also assumes too much, since matching a category doesn't guarantee approval.